Volunteers at a public library rely on a small tool that writes two-sentence blurbs for new arrivals. It was built on Claude Haiku 3 through the Claude API. The developer who inherited it would rather not touch the code, and wonders about pointing it at a cloud provider to keep the same model, or stepping up only as far as Claude Haiku 3.5.

Neither route works. Claude Haiku 3.5 and Claude Haiku 3 are both retired on the Claude API, on Amazon Bedrock, and on Claude Models on Google Cloud (Google managed).

The tool can move to Claude Haiku 5.5, replacing `claude-3-haiku-20240307` with `claude-haiku-5-5`. The new ID is only one step. The developer also makes every change required when migrating from Claude Haiku 4.5, such as removing `temperature`, `top_p`, and `top_k`, followed by the extra changes for these two older models.